**Sequence of a client intake in the legal-clinic plugin**

Law school clinics using the legal-clinic plugin from Anthropic's anthropics/claude-for-legal repository run new-client intakes with the client-intake skill. Its instructions to Claude follow this order.

**Invocation.** The student runs the command when starting an intake, conducting the interview or writing up a new client's situation. A practice area hint may be passed as an argument, but it is optional.

```
/legal-clinic:client-intake
```

**Loading context.** Claude first reads `~/.claude/plugins/config/claude-for-legal/legal-clinic/CLAUDE.md`. From it come the practice areas the clinic covers, its intake templates, its supervision style, its jurisdiction and its flag triggers. A clinic with multiple practice areas has templates per area.

**Practice area routing (Step 1).** The client is asked, "Tell me what's going on — what brought you to the clinic today?" The open wording reflects the skill's observation that clients know their problem, not necessarily the legal category. The answer determines the template. When the clinic handles multiple areas and the problem spans them, all relevant areas are noted; the skill's examples are a housing client who mentions immigration status and a family client who mentions domestic violence.

**Interview and screening.** Practice-area questions come next, with Claude listening for issues from other areas throughout. Conflict check flags and triage classification follow.

**Output.** The sequence ends in a formatted case summary with an AI-assisted label, verification prompts and supervision routing.

**After the output.** The student analyzes the summary, and the professor reviews it. Case acceptance is never a step that the skill performs, because it assigns that decision to the student's analysis and the professor's judgment and limits Claude to accelerating information-gathering and structuring.